Session files can be lost at the moment self-hosted Claude Managed Agents 0.16.x or earlier starts during a rollback, and only Docker Compose deployments can recover them, so copy anything important beforehand. That precaution follows a shutdown sequence: clients stop first, running sessions get the chance to finish, and self-started workers stop afterward. The sequence means planned downtime, and it opens the rollback method known as a redeploy of the old release.